Amara chose a British dictionary in her `~/.claude/settings.json`. Today she launched Claude Code with a colleague's file, `claude --settings spellcheck.json`, and her dictionary choice seems to have vanished. The file contains only this:

```json
{
  "spellcheck": { "enabled": true }
}
```

Claude Code doesn't merge `spellcheck` fields from different places. When several places define the setting, it takes exactly one: managed settings first, `--settings` second, user settings last. Because the flag supplies `spellcheck` in this session, the `language` in Amara's user settings has no effect.

To keep her dictionary, she can add `"language": "en_GB"` next to `enabled` in `spellcheck.json`, or start without the flag so that her user settings apply. If her organization's managed settings define `spellcheck`, that version is used over both.